Steps 2 and 3 of the Claude Code Migration Kit test the translation rules and then apply them. Step 2, driven by `prompts/03-stress-test.md`, runs a dual-translation bakeoff plus a pilot run on a handful of nasty files, and rule changes are its only surviving output. Step 3, driven by `prompts/04-translation-kickoff.md` and `scripts/queue_runner.mjs`, translates everything. Each unit gets an implementer, two adversarial reviewers and a fixer, fanned out over a mechanical queue. The compiler is not run yet.